**Q: I assumed Claude always knows what's happening right now, like today's news. Isn't it pulling current information whenever I call it through Amazon Bedrock?**

No. By default, Claude has access only to the information it was trained on. Without tools, it cannot give you current information such as today's weather or recent news. This is one of Claude's key limitations, and tools are the way to solve it. A tool connects Claude to an external data source: Claude requests the data it needs, your server runs code to retrieve it, and Claude answers using what comes back. If your Bedrock application needs up-to-date facts, plan to implement tool use instead of relying on Claude's training data.